**Q: I figured rewinding in Claude Code permanently erases the messages after the point I pick. Is that correct?**

No, a rewind is not a deletion. When you use `/rewind` to go back past some messages, those messages remain in the session's transcript until the retention sweep, Claude Code's cleanup process, deletes that transcript. The prompts you typed also remain in your prompt history.

If you want a project's transcripts and prompt history removed, that is a separate step: run `claude purge` in your shell. Pasted images and large pasted text outlast a purge until the retention sweep deletes them by age.